**Memo: reading the hillclimb result for variant `v3`**

To the team deciding whether to adopt the new system prompt. The figures come from our hillclimb `state.json` (state schema v2), test split, metric `correct`.

**The objection.** The unpaired `SplitScore` intervals overlap. Baseline scores 0.62 (0.48 to 0.76) and `v3` scores 0.68 (0.54 to 0.82). That overlap does not establish that the two perform the same. Those intervals include the spread between easy and hard cases.

**The paired figure.** A `PairedDelta` compares the variants on the same cases, so between-case variance cancels and the test is more powerful. Ours reads:

```json
{ "mean": 0.06, "ci_lo": 0.02, "ci_hi": 0.10, "n": 40, "significant": true }
```

Each of the 40 cases present in both variants contributed one delta: the `v3` mean over its reps (repeated attempts) minus the baseline mean over its reps. Those deltas average 0.06. The bounds 0.02 and 0.10 form a Wald confidence interval over the per-case deltas. Zero lies outside it, which is the condition for `significant` being true. Had `ci_lo` been negative with the same upper bound, the flag would be false and the renderer would leave the cell neutral instead of heat-tinting it.

**A check on attribution.** Every `RepResult` can carry `model`, the id of the model that produced that rep, read from the response. I compared those values across both variants and found one id throughout, so both variants ran on the same model.

**Recommendation.** Adopt `v3`.